One hour shows up twice as a default in Claude Platform's Workload Identity Federation, for two different settings. When the question is how far apart `iat` and `exp` may be in the JWT your identity provider issues, the setting is the issuer's maximum lifetime, adjusted per issuer in the Claude Console. The other default is `3600` seconds on an integer resource field that allows `60` through `86400`, with Anthropic refusing other values at request time. That field is `token_lifetime_seconds`.